**Q: How do I keep outsiders from using Claude Tag in channels shared across our Enterprise Grid workspaces? They post from all over.**

Restrict who can use Claude. An Owner goes to **Claude's access > Channels > Slack**, opens the **Advanced** tab, and turns on the toggle under **Access**. On the Enterprise plan it's **Restrict to roles with Claude Tag access**, which requires a role granting the **Claude Tag in Slack** capability. On the Team plan it's **Restrict to your organization**, which requires a Claude account in your organization.

The restriction checks each sender's Claude account or role whichever workspace they post from, so it works in cross-workspace channels. Members of your own paired workspaces who lack the account or role lose access too, and the toggle covers DMs as well as channels.